# Four situations that end a message thread

Message threads are a beta feature of the Claude Messages API (header `message-threads-2026-08-12` on every request of a thread). A create request, marked `"thread": {"type": "create"}`, stores the conversation on the server. Each continue request then sends only the new messages and names the previous response `id`. A thread is append-only and keeps one model, and those two properties explain most cases in which continuing is the wrong move.

**A refusal.** When a response has `stop_reason: "refusal"`, do not continue from it. Start a new thread in which the turn that led to the refusal is rephrased or left out. The SDK's thread helper handles this case.

**Output that never matches its schema.** This shows up as `stop_reason: "schema_enforcement_failed"`, or as an `error` event on a stream. The API might not store such a response, although the SDK helper can keep it. A hand-written loop that uses a schema or strict tools should drop the response from its own history and open a new thread without it, instead of waiting for a 404.

**A fallback model answered.** With server-side `fallbacks`, a response written by another model has a `fallback_message` entry in `usage.iterations`. Because the thread keeps one model, that response is not stored. Send the full conversation, meaning that response and the next message too, in a new create request that still carries the server-side fallback beta header. The helper does this as well.

**The conversation needs compacting.** Earlier turns of a thread cannot be swapped for a summary. Write the summary in application code, then send it as an ordinary message in a new create request together with `system` and `tools`.